`model.speed` is the inference speed mode of a Managed Agents agent, and it has two values. `"standard"` is the default. `"fast"` provides significantly faster output token generation at premium pricing. Not all models support `fast`, and an invalid combination is rejected at create time. The setting belongs to the `model` configuration of the agent returned by the Claude API's `POST /v1/agents`, a beta endpoint requiring `managed-agents-2026-04-01` in the `anthropic-beta` header.

```json
{"speed": "fast"}
```